**Does the Claude API report the amount of thinking before a response finishes?**

*New here, so forgive the vocabulary. I'd like some number that grows while Claude reasons.*

Yes, as a beta feature for streaming requests, called the estimated token count. You opt in by sending a beta header with this value:

```
thinking-token-count-2026-05-13
```

With the header in place, `thinking_delta` events (the stream events for a thinking block's content) gain a field named `estimated_tokens`. Each value approximates the reasoning tokens since the previous estimate, so sum them to get your growing number, and skip any that are `null`.

Availability depends on model and `display` value. Claude Opus 5.6 and Claude Sonnet 5.6 send estimates with any `display` value; other models send them with every value except `"summarized"`. Billing figures still come from `usage`.